**Handling a 400 or 403 when updating an external key**

A client that receives a failed response while updating a CMEK external key config in the Claude API can read `error.details.error_code` from the body to see whether a specific code was returned. A 400 status may carry `external_key_in_workspace_policy`, while a 403 status may carry `sandbox_egress_restricted`. General HTTP errors remain possible as well, as with every method. Both named codes are listed for the Update External Key endpoint.